**We run the openshell-policy quickstart. Which `agentpolicy` commands am I, the operator, meant to run myself to change policy or halt agents?**

Two pairs. In this Claude Managed Agents reference from anthropics/claude-quickstarts, the operator runs `agentpolicy promote` and `agentpolicy shrink` by hand. Each prints a proved change to a profile's starting grants, the `policy.yaml` for that kind of agent, as a diff. Adding `--apply` writes the change. The other pair, `agentpolicy stop` and `agentpolicy resume`, is the kill switch, which the operator uses on demand. The reviewer service's circuit breaker goes through the same path as that kill switch.